Claude Sonnet 5.6 brings two changes for Claude API applications that migrate to it after running with thinking off. First, thinking is always on and can add cost and latency, so begin at `low` effort. Second, progress updates, the notes Claude writes between tool calls, are hidden by default once they run longer than a sentence or two. Those longer updates arrive as empty `thinking` blocks unless the request sets the display value to show them.